Prompt caching was active in every session, yet the bill still reached $0.729 USD for 45 Claude Haiku 5.5 requests whose history was never condensed. Condensing it at the 150,000-token default brought a session to $0.272 USD, and doing so at the minimum of 50,000 brought it to $0.075 USD. Anthropic measured these Messages API sessions on October 21, 2026, using filler text and one-word replies, which kept summaries to between 184 and 640 output tokens. Of the four settings tried, the dearest was the one with compaction at a token threshold turned off.